**Let Claude access this project from elsewhere** is the per-project switch in Claude Code Projects (public beta) that decides whether Claude in your other projects can access a project. Find it in **Project settings > General** of the project you want Claude to read, either at claude.ai/code or in the desktop app. While it is on, Claude Duet can access that project as well. Access of this kind is available on Pro, Max, and Ultra plans and is off for each project by default.